**When sec-default's `tool.check` hook fails**

The `tool.check` hook of Claude Code's sec-default mod has a `.catch` for its own failure. It answers from the one run of the hook chain that it can read. A verdict that none of the person's plugins rewrote stands, and so does one that they tightened. A verdict that they rewrote, or a run that rejected, is refused in sec-default's own words, since the rules and hooks were never consulted.